A bootstrap URL combined with a device's own inference connection behaves differently since Claude Desktop v20.24353.0 (2027-01-05) in third-party (3P) deployments. On devices that set both, once the organization's server has named a different connection, sessions and scheduled tasks can't start after a launch until the server sends a valid connection. Administrators therefore need to keep that server reachable.